Keeping the environment key out of every container has a visible side effect in the `docker-memory/` demo, one of the self-hosted sandbox demos in anthropics/claude-quickstarts. Its containers authenticate with a per-session token, while the skills API requires the environment key. A skill download from inside the container therefore doesn't succeed. The runbook treats the result as expected behavior, and it appears in the container log as `failed to download skill`.